**Decision guide: which response fits an MCP tunnel incident in Claude Enterprise?**

Work through these questions in order.

**Is this a research preview tunnel?** Open the tunnel's page. A **Beta** badge, a **Beta token**, or a missing **Connect tokens** section means that the research preview tunnel response comes first. Skip it if those steps already directed you to the standard compromise response.

**Does the page show a Tunnel token?** This appears in place of a banner or **Beta token** when the organization has no access to MCP tunnels. What you can do with the token selects your steps:

| What the Tunnel token allows | Steps to follow |
|---|---|
| Showing its value | Those for "This is a beta tunnel." |
| Rotation only | Those for a **Beta token** |

**What could have been exposed?** Use the compromise response, which shuts down and replaces the tunnel, if a setup token and a connect token could both be out. The same holds for the private key of your certificate authority (CA) or server certificate, and for the `mcp-tunnel` Secret or `data/` directory that can contain it.

**Are there other warning signs?** Choose the compromise response as well if you suspect an intruder in an Owner's account or session, or in a cluster or host running the tunnel stack. It also applies when a revoke of a leaked token failed twice, or when you checked every install's CA fingerprint and no one can explain a CA or token on the tunnel.

**Did nothing match?** Respond to a leaked token instead.